**`/statusline` in Claude Code**

`/statusline` configures the status line in Claude Code. It can be used in two ways. You can follow the command with a description of what you want the status line to be, since text after a command name becomes its arguments. Or you can run it with no arguments, in which case Claude Code auto-configures the status line from your shell prompt.

```
/statusline
```